**Once I've narrowed things down to a couple of doctors in Vital Care Finder, I think I can see where their offices are and phone them from there. Have I got that right?**

That is right. According to its Claude marketplace listing, the Vital Care Finder plugin lets you do three things with the US providers it finds: open a provider's profile, view locations on a map, and call the practice directly. The call matters because the plugin does not book appointments. Its listing advises confirming availability with the provider, so phoning the practice is a natural next step after you have looked at the profile and checked the location on the map.